**Q: Timeouts in the Anthropic Python SDK: did client-wide and per-call settings arrive together?**

These were two changes, about three months apart. Version 0.3.10 of the Anthropic Python SDK (anthropic-sdk-python), released on 2023-08-16, allowed a default timeout to be set for clients. Version 0.6.0, released on 2023-11-08, then added support for passing an `httpx.Timeout` to a method's timeout argument. `httpx.Timeout` is the timeout type from the httpx HTTP library. The first change concerned the default held by the client, while the second concerned what type of value an individual method call accepts. A project pinned between those versions, such as 0.4.0, had the client default but predated `httpx.Timeout` support on methods.